**You think someone else may have your Claude API key**

A developer who has reason to believe that a Claude API key has been exposed needs to decide what to do first and how soon. Anthropic's advice covers both: act right away, and take the key out of use by revoking it. Being unsure is no reason to delay, because the advice is written for keys that may be compromised. The action that carries this out is called "Delete API key," and it is found in the Claude Console once you have logged in.